Quarterly profit and loss figures and year-end contractor payments for 1099s call for different queries in each accounting or payments tool. Anthropic's small-business plugin, published on GitHub in anthropics/knowledge-work-plugins, spells those queries out connector by connector for its tax-season-organizer skill. Because the quarterly mode and the year-end mode are both about US federal tax, none of the queries start until the skill's Step 0 has checked the country. The file holding these instructions is titled Connector Query Guide.